**Naming a destination channel for `!fork`**

To send `!fork` to another channel in Claude Tag (Claude in Slack), pick the channel from Slack's `#` autocomplete so that it arrives as a channel mention. The destination has to meet two conditions: it must be a public channel, and both you and Claude must be members of it. The thread that you fork from also has to be in a public channel, with Claude already part of it.

```text
@Claude !fork #channel <prompt>
```